**Q: Why does my Common Room watchlist report say an account visited pricing "in the window" with no date?**

The query results contain no visit date. To find visits to high-intent pages (pricing, docs, security, integrations), the watchlist skill queries Organizations with `groupWebVisitLastSeen` in the reporting window, filtered by `groupWebVisitPagesViewed` for those pages. It reports a match as "visited [pages] in the window".

Newly engaging contacts work similarly. The skill queries contacts at watchlist accounts with `memberLastActivity` or `memberWebVisitLastSeen` in the window and requests `recentActivities` for dated activity. Contact results carry no visit date either, so a contact's web visit appears as "visited in the window".